A person looking for Claude Code inside the Claude Desktop app finds it under the tab labeled Code. For longer agentic work, the same app provides Cowork, and chat is available there too. So when instructions for Claude Desktop refer to the Code tab, they mean Claude Code running in the desktop application alongside chat and Cowork.